**When developers behind a gateway report auto mode errors**

An operator who routes Claude Code traffic through an LLM gateway may hear that auto mode isn't working for some developers. The thing to establish is whether the server-side checks, auto mode's classifier review on the server, actually get through to the affected sessions. Messages that call for this investigation include `Auto mode can't check actions in this session` and `this session isn't eligible`. Other messages of the same kind deserve the same check.